# Decision guide: which way of running Claude Code is covered by the BAA?

This guide applies to a Claude Enterprise organization with the HIPAA configuration applied. That setting places local Claude Code sessions under the organization's Business Associate Agreement (BAA) with Anthropic. All of the options below are available to use, but only some may process protected health information (PHI).

**Is the session in the VS Code or JetBrains extension?** It isn't covered. These sessions do receive the HIPAA configuration and do run on the member's computer, but Claude Code (local mode) is defined as the terminal and the Code tab of Claude Desktop only.

**Does traffic pass through a cloud provider or gateway?** Sessions through Amazon Bedrock, Google Cloud's Agent Platform, Microsoft Foundry, an LLM gateway or a custom base URL run without the HIPAA configuration and aren't covered. Local mode coverage depends on a direct connection to Anthropic.

**Is the session using a Claude Console API key?** The HIPAA configuration doesn't apply to it, so the answer depends on zero data retention (ZDR) in the Claude Console organization:

| Claude Console organization | Result |
| --- | --- |
| ZDR enabled | Covered through ZDR, not through the HIPAA configuration |
| ZDR not enabled | Not covered |

**Is it Claude Code in the terminal, signed in with a Claude Enterprise account?** The terminal is available to members whose seat includes Claude Code. It is covered when the member signs in with that Enterprise account and Claude Code reaches Anthropic directly, with no cloud provider or gateway in between.